Late on a Friday, Owen, the only developer at a small events agency, launched his freshly compiled video app and watched it quit, complaining that it couldn't open a library file.

The message was "libQt5Core.so.5: cannot open shared object file", a common issue with the Zoom Video SDK on Linux. The Qt5 dependencies guide in the partner-built Zoom plugin, in Anthropic's knowledge-work-plugins repository, says to check the library path and then add the SDK library directory:

```bash
# Check library path
echo $LD_LIBRARY_PATH

# Add SDK lib directory
export LD_LIBRARY_PATH=$LD_LIBRARY_PATH:/path/to/lib/zoom_video_sdk
```

The alternative, which the guide recommends, is to set the directory in the CMake RPATH, a library path configured on the build target:

```cmake
set_target_properties(${PROJECT_NAME} PROPERTIES
    BUILD_RPATH "${CMAKE_SOURCE_DIR}/lib/zoom_video_sdk"
    INSTALL_RPATH "${CMAKE_SOURCE_DIR}/lib/zoom_video_sdk"
)
```